`guest_policy` is the Claude Tag setting for what Claude does in a Slack channel while a Slack guest is in it. The Anthropic Terraform provider's `anthropic_beta_claude_tag_slack_channels` data source returns it read-only under `items.settings`, as a nested object whose options are `allow`, `channel_only` and `restrict`. As with `enabled` and `model`, the nearest settings level that sets it decides.

```hcl
data "anthropic_beta_claude_tag_slack_channels" "example" {
  slack_workspace_id = "T0123ABCD"
  include_inherited  = true
}

output "guest_policies" {
  value = data.anthropic_beta_claude_tag_slack_channels.example.items[*].settings.guest_policy
}
```